# Runbook: turning on the Compliance API for Claude Enterprise

Follow this order when a Claude Enterprise tenant adopts the Compliance API. In a tenant, one parent organization handles identity, SSO and SCIM centrally, and the workload organizations under it are its linked organizations.

1. **Stay out of Claude Console for key creation.** The parent organization is not listed at `platform.claude.com`, and it holds no workloads, Claude API keys or Admin API keys. Compliance Access Keys come from **Organization settings** in claude.ai.
2. **Enable the API at the parent level.** The primary owner does this on the API settings page in claude.ai (**API** under **Organization settings**). When the parent is enrolled in Centralized Management, the job moves to a parent organization owner, who uses the API keys page of admin.claude.com. All linked organizations, claude.ai and Claude Console alike, inherit the enablement.
3. **Settle the key's reach before creating it.** Access is fixed at creation. Unless the key is created at admin.claude.com, it covers a single organization.
4. **Create the Compliance Access Key.** It is issued on the claude.ai API settings page and starts with `sk-ant-api01-...`. It serves the Activity Feed, chats, files, projects, sessions in apps such as Cowork and Claude Code, users, organization metadata and organization settings. Parts of the Safety Cases API are the one area of the Compliance API that it does not reach.
5. **Put the key in a secrets manager.** With `read:compliance_user_data`, it can read all chats, files, projects and session transcripts in the organizations it covers, even content that the primary owner never saw. With `delete:compliance_user_data`, it can permanently remove chats, files, projects and code artifacts. Keep it out of source control and SIEM forwarder configuration.

This runbook does not apply outside a Claude Enterprise tenant, because Compliance Access Keys are offered only to organizations inside one.